# Questions and answers: connectors, Customize and Setup in Claude Desktop

**Why does Cowork show a dialog when I accept a suggested connector?**
Claude Desktop v2.7032.0 (2026-09-22) added two messages to that path in Cowork: the health-data consent dialog and the Microsoft 365 work-account notice. They appear before the connector is added, whether it was offered by a suggestion in the chat or by the suggested-connectors card.

**Where did the skills, plugins and connectors tables go?**
In third-party (3P) deployments, where an organization manages the app's configuration, v2.2553.0 (2026-09-17) replaced the old tables in Settings. Customize became a full page with redesigned Skills, Plugins and Connectors lists. The lists have search, an Add menu, and a page for each item.

**Is Memory in Customize too?**
In 3P deployments, look under Settings, where v2.2553.0 moved Memory.

**My custom connector is rejected in a 3P deployment. What changed?**
Validation checks the metadata of the connector's OAuth authorization server. A temporary exception for a specific vendor was taken out in v2.7032.0. From that release, metadata whose declared issuer does not match the metadata URL is refused, as it was before the exception existed.

**Can an administrator enter an empty list in the Setup window?**
For two keys, v2.2553.0 made that possible in 3P deployments: `allowedPluginMcpServers` and `allowedWorkspaceFolders`. The first is the allowlist of plugin MCP server URLs, where an empty list permits no matches while `managedMcpServers` and organization plugins continue to connect.